Turning off unneeded tools is the fix in the Claude Managed Agents risk detection example of a support triage agent. That agent was flagged with a high-risk session after it followed instructions hidden in a ticket. The administrator turns off the tools that the agent doesn't need, either by clicking **Open agent** and editing it directly or by sending the fix prompt to Claude Code.